A treasury analyst wants one Ethereum wallet's activity in the chain's own coin tracked through changes in its balance, once a day. TRES Finance calls this balance diff, and it is configured through a balance rollup setting.

The tres-settings-management skill in the TRES Finance plugin for Claude Code lays out five steps. Claude resolves the wallet's `id` with `internalAccount(identifier: "0x...")`, then reads its present settings with `platformSettings(platform: ETHEREUM, internalAccountId: {id})`. It describes the plan as "Adding balance rollup for native asset (DAILY interval) on wallet {name} / ETHEREUM" and waits for approval. After the analyst agrees, the skill's Ethereum example has Claude execute:

```graphql
setPlatformSettings(platform: ETHEREUM, internalAccountId: {id}, balanceRollupSettings: {assetIdentifiers: ["native"], interval: DAILY})
```

The identifier `"native"` stands for the chain's native asset; tokens are identified by contract address instead.